**Adding a new feature to the email agent demo from cooperating parts**

An email thread visualizer, as sketched for the email agent demo in `anthropics/claude-agent-sdk-demos`, combines several pieces: a state type with the ID `thread_visualizer`, a listener that builds thread relationships, actions that archive or mute a thread, and React components that draw a graph. The proposed design lets users easily introduce further state types and components. The demo's UI State and Components Specification has a term for each property. Actions, listeners and components cooperating is composability, and the ease of adding new types and components is extensibility.